The finance spreadsheet for a hotel concierge bot assumes that reusing the cached city guide always costs a tenth of normal input. After the team moves from Claude Fable 5 to newer models, the forecast overshoots the real spend.

With prompt caching, the price of a cache read is a share of the base input price, and the share differs by model. It is 2.5% on Claude Fable 5.2, Claude Mythos 5.2, Claude Fable 5.1 and Claude Mythos 5.1. It is 5% on Claude Opus 5.6, Claude Opus 5.5, Claude Sonnet 5.6 and Claude Sonnet 5.5. Other models, such as Claude Fable 5, charge 10%. Per million cached tokens read, that works out to $1 on Claude Fable 5, $0.20 on Claude Fable 5.2, $0.20 on Claude Opus 5.6 and $0.10 on Claude Sonnet 5.6. The spreadsheet needs one rate per model.